**`tag_key_not_list`**

`tag_key_not_list` is a `400` error code from the Claude Admin API's project tags endpoints, a beta feature. It tells you that the tag key takes any value, so you can't list its values or add to them. No adding step is needed for such a key: set the value on a project without adding it first.